**Q: I DM'd @Claude to test our new Google Cloud connection and got a 403. Did I break my IAM setup?**

If the reason starts with `request blocked: federated connections work only in agent sessions`, the problem is where you tested. A direct message with `@Claude` is a personal session, and personal sessions run under a person's own account. Claude Tag's federated connections, including a Google Cloud identity, work only in agent sessions, such as a Slack channel where Claude has its own agent identity. Go to a Slack channel where the connection applies, open a new thread, and repeat the test from there.